**Q: I already added our Linear key on the Claude's connectors tab in Claude Tag. Now I'm adding Linear to a bundle and I can't find that key in the list. Where's the picker?**

There isn't one. In Claude Tag, adding a connector under a bundle's **What's in it** creates a new credential that belongs to that bundle. (A bundle is a named set of connectors and other access that applies to the places you choose.) Credentials you've already added on the **Claude's connectors** tab can't be selected there, and neither can credentials held by another bundle.

If your goal is a single credential used in several channels, keep it on the **Claude's connectors** tab and choose its places under **Assign access**, or put the connector in a bundle that holds nothing else.